**Custom tool event in Claude Managed Agents, C#: which permission values mean "execute"?**

Only `"allow"` means run it immediately. For a `BetaManagedAgentsAgentCustomToolUseEvent` in the beta API (`client.Beta`), read the permission from the stream item with `e.EvaluatedPermission?.Raw()` and branch on it:

- On `"allow"`, run the tool and send its result.
- On `"ask"`, get approval, send a confirmation, and run only after the server echoes an allowing confirmation with a non-null `ProcessedAt`.
- On `"deny"`, do nothing, because the server answers a denied call.
- On any other value, leave the tool unrun and throw.

The last branch, with `call` as the event and `permission` as the string, throws like this:

```csharp
throw new InvalidOperationException($"Not running {call.ID}: its permission is '{permission}'");
```

Skip a call altogether if the stream has already shown a result for its ID.